**I typed `/remote-control` in a Claude Desktop Code session, expecting it to toggle the connection off, but the session is still on my phone. Why?**

The command doesn't switch Remote Control off in a session that connected automatically when it started. Remote Control, the link that shows a local or SSH session on your other devices, stays on, and the session displays this line:

`Remote Control is already on. This session connected automatically when it started.`

Click **Turn off** on that line and the session disconnects. You can also skip the command: turning off the session's own **Remote Control** switch keeps that one session off your other devices. The switch is in the **Environment** card of the session details panel.